**How to move an Enterprise organization to group-based Claude Code settings**

These steps cover the switch from a single Claude Code configuration to separate configurations per group on a Claude Enterprise plan.

1. **Confirm that the organization is eligible.** Group-based Claude Code settings are generally available, with one exception: organizations that have HIPAA enabled.

2. **Have the groups ready.** The organization's identity provider can supply them through SCIM. Alternatively, create them in the admin console.

3. **Open Claude Code managed settings.** Setup for group-based configurations starts there. Give each group its server-managed settings and rank the groups, since the ranking decides which configuration a member of several groups gets.

4. **Preview the result before switching.** The Check effective settings tool shows what a given member would receive under the group-based configurations. Use it ahead of the switch, while members' current settings are still untouched.

5. **Make the switch.** An Owner or Primary Owner switches the organization to group-based configurations. Until one of them does so, nothing changes in the organization's Claude Code settings.

6. **Reverse it if needed.** The switch is not one-way. An Owner or Primary Owner can switch back afterward.

The order of steps 4 and 5 matters. Because the change takes effect only when an Owner or Primary Owner makes the switch, the period before it is when Check effective settings can be used to see what individual members would get.